A 400 in response to a `user.message` can mean that the Claude Managed Agents session is waiting for the client to act. Sessions usually queue messages, but one in this state takes settle events only, and the 400 is avoided just when the session has async tools. The state shows as `stop_reason: requires_action`. A second state restricts input to settle events too: the session has hit its budget and stays paused until that budget is altered or removed. That pause is reported as `budget_reached`.